**I want a ceiling on how hard Claude Code reasons, without locking myself to one level. Possible?**

Use `maxEffortLevel`, available in Claude Code v2.1.267 or later. Effort level governs how deeply Claude reasons: lower is faster and cheaper on simple tasks, higher goes deeper on complex ones. This key sets an upper bound for the session and keeps the levels beneath it selectable.

```json
{
  "maxEffortLevel": "medium"
}
```

Accepted values are `"low"`, `"medium"`, `"high"`, `"xhigh"` and `"max"`. Writing `"max"` imposes no cap at all, and the key is unset by default, so there is no cap until you add one. Enforcement happens on the client, so some requests can still run above the limit.